A release manager named Tobias is reviewing the automation in the claude-agent-sdk-python repository. Before he lets teammates use its commit shortcut, he wants to know which shell commands the shortcut lists for Claude, and whether pushing to a remote is among them.

The answer sits at the top of `.claude/commands/commit.md`, the Claude Code custom slash command for creating a git commit. Its frontmatter, the settings block at the head of the file, limits the tools with one line:

```
allowed-tools: Bash(git add:*), Bash(git status:*), Bash(git commit:*)
```

Three entries appear there, each a Bash pattern for a git subcommand: `git add` for staging, `git status` for inspecting the working tree, and `git commit` for recording the change. Nothing else is listed, so Tobias finds no entry for pushing.